A request that fetches one vault (a store of agent credentials) from the beta Claude API can carry an API version, a list of beta values and a workspace ID in its headers. The version is a string, the beta values form an array of AnthropicBeta items, and the workspace ID is a string. All three are optional on `GET /v1/vaults/{vault_id}`, and their names are `anthropic-version`, `anthropic-beta` and `anthropic-workspace-id`.